**Three tiers of permission in a Claude Opus 4.6 agent prompt**

A prompt for an autonomous coding agent on Claude Opus 4.6 can sort actions into those Claude may take freely, those it must ask about, and those it should not take to get past a problem. The sorting matters because, without guidance, this model might take actions that are difficult to reverse or that affect shared systems. Deleting files, force-pushing, and posting to external services are examples.

**Go ahead.** Guidance that opens with "Consider the reversibility and potential impact of your actions" encourages local, reversible work such as editing files or running tests.

**Ask first.** The same guidance requires asking the user before anything destructive, hard to reverse, or touching shared systems. Examples make the boundary concrete:

```text
Examples of actions that warrant confirmation:
- Destructive operations: deleting files or branches, dropping database tables, rm -rf
- Hard to reverse operations: git push --force, git reset --hard, amending published commits
- Operations visible to others: pushing code, commenting on PRs/issues, sending
messages, modifying shared infrastructure
```

**Not as a shortcut.** A final rule covers obstacles: destructive actions are no way around them. Claude should not bypass safety checks, for example with `--no-verify`. It should not discard files it doesn't recognize either, because they may be in-progress work.

Test files need a separate instruction. Editing files sits in the first tier, yet on a task spanning multiple context windows, the tests that Claude wrote before starting and tracks in a file such as `tests.json` support its long-term ability to iterate. Tell Claude that removing or editing them is unacceptable because missing or buggy functionality could result, and repeat the warning against removal in a notes file such as `progress.txt`.